**Q: My project is open source and the repo is public. Am I right that running the Claude Security plugin in CI could expose a bug I haven't fixed yet?**

Yes, you are right. On a public repository, the output of the Claude Security GitHub Action can disclose a live vulnerability. This applies to both kinds of output: the review that a pull request scan posts, and the job summary where a scheduled scan writes its report. If that disclosure is a concern, the plugin's CI documentation advises scanning locally instead of in CI. A local scan with the Claude Security plugin runs inside your own Claude Code session, as the plugin's README describes.